**Q: What survives and what gets destroyed when we purge credentials after an MCP tunnel compromise in Claude Enterprise? We brought our own CA and have a couple of backup copies.**

At most one copy survives. If your security team needs evidence, put a single copy of the stored credentials in encrypted offline storage before you delete anything, and keep it after the cleanup.

Everything else is on the delete list: the credentials that the install stored, the certificate authority (CA) that you deployed yourself, and every other backup. The backups have a timing condition, which is that you delete them when no install uses the CA. Deleting all of this ensures that a new install doesn't use the CA again.